**Q: Who writes what in the Python reference custom tool loop for Claude Managed Agents? I'm unsure which concurrency and retry work falls on me.**

You supply two `async` functions: `call_tool`, which runs a tool, and `approved_by_user`, which asks a person. The loop itself is asynchronous, is built on `AsyncAnthropic`, and awaits them:

```python
approved = await approved_by_user(call.name, call.input)
text = await call_tool(call.name, call.input)
```

The loop does the rest. It answers tool calls side by side and retries sends that fail. Its `send` helper waits 10 seconds and tries again on server errors and on 408, 409 or 429, raises on 401 or 403, and drops an event refused with any other status below 500. Use Python 3.11 or later and `anthropic` 2.19.0 or later.